A founder uses Claude Opus 4.6 to draft storefronts for a secondhand vinyl marketplace. The drafts arrive with a purple gradient on white and a layout that could sell any product. The founder rejects them one by one but has no written rule describing what is wrong.

Anthropic's sample `<frontend_aesthetics>` system prompt snippet, intended for better frontend design, already spells the rule out:

```text
Avoid generic AI-generated aesthetics:
- Overused font families (Inter, Roboto, Arial, system fonts)
- Clichéd color schemes (particularly purple gradients on white backgrounds)
- Predictable layouts and component patterns
- Cookie-cutter design that lacks context-specific character
```

The second item names the purple gradient, while the third and fourth describe the interchangeable layout. Right after the list, the snippet asks for unexpected choices that feel designed for the context. The founder places the whole snippet in the system prompt and describes the record shop in the request.